An inventory-software vendor deploys its Claude-powered assistant on whichever cloud each retail customer already uses. The team wants answers to appear progressively everywhere and needs to know where that works.

Streaming of Messages API responses is a stable feature on these platforms:

- Claude API
- Amazon Bedrock
- Amazon Bedrock's `bedrock-runtime` endpoint
- Claude Platform on AWS
- Claude Models on Google Cloud, both Anthropic managed and Google managed
- Microsoft Foundry

One entry needs care. Streaming normally means that the response arrives incrementally as server-sent events (SSE). The `bedrock-runtime` endpoint supports streaming at stable status, but it does not stream plain server-sent events. If the vendor has written its own parser for plain SSE, it should not assume that the parser can read `bedrock-runtime` output.